Anthropic's Founder's Playbook, a guide to building an AI-native startup, gives the founder a first goal for the MVP (minimum viable product) stage: translate a validated problem into a working product that real users will actually use. The guide does not mean the full version with every roadmap feature. It means the smallest, most focused iteration of the idea, one that puts a real solution in front of real users and generates real evidence of product-market fit.